The Files API lets a developer upload an image once and receive a `file_id` that identifies it. Later messages to Claude reference that ID instead of resending base64 data. It is the image source suited to two situations: images that will be used repeatedly, and cases where the developer wants to avoid encoding overhead. It cannot serve as an image source on Amazon Bedrock or Claude Models on Google Cloud (Google managed).